A coding agent that edits files, runs code, and operates a computer on Claude Opus 4.1 or an older Opus model has three tools to upgrade for Claude Fable 5.2. Text editor, code execution, and computer use all go to their latest versions. The editor needs two further changes: delete the handling for its `undo_edit` command, and declare the tool under the name `str_replace_based_edit_tool`.